**transaction_profile.txt format**

`transaction_profile.txt` is an optional file defined by the `tres-erp-rule-suggestions` skill in the TRES Finance plugin for Claude Code. It has six sections, each listing transaction counts: wallets, tags, verified asset classes, unverified asset classes, financial actions, and wallet by asset class.

```
WALLETS (N unique):
  <platform>:<identifier> (<name>) | X txs

TAGS (N unique):
  TAG_NAME: X txs

ASSET CLASSES (verified):
  Asset Name: X txs

ASSET CLASSES (unverified):
  Asset Name: X txs

FINANCIAL ACTIONS:
  action_type: X

WALLET x ASSET CLASS:
  <wallet> → Asset1 (X), Asset2 (Y)
```